What makes a production input useful for testing, its shape and its difficulty, can be preserved while the identifying details are swapped out. An eval for a Claude-powered app can therefore use rewritten stand-ins when the originals contain PII or face deletion under a retention policy, provided the owner sees each rewrite first. An owner who would rather handle the raw data personally can pull a sample and anonymize it instead. `/claude-api build-eval` lists both routes next to a third, in which the runner fetches inputs by identifier.